# Questions and answers for a lawyer reviewing oc-status drafts

The oc-status skill belongs to the litigation-legal plugin in Anthropic's GitHub repository anthropics/claude-for-legal. It drafts weekly status requests to outside counsel for an in-house lawyer to review and send.

**Why did this matter get a draft?** Under the default filter, its status is not closed, and both `outside_counsel.firm` and `outside_counsel.lead` are set in the portfolio log. It also meets one of two timing tests: the last update is over 10 days old, or its `next_deadline` falls within 21 days.

**Why is an active matter missing?** One reason is recency. Claude is told to pass over matters that had a status update in the last 10 days, since they need no second ping.

**Why is there a markdown file but no Gmail draft for one matter?** If `outside_counsel.email` is null, the Gmail draft is skipped for lack of an address. The markdown version is produced anyway.

**What should the body ask?** The skeleton has four numbered items. They cover status since the last update captured in the matter's `history.md`, upcoming deadlines with confirmation of the coverage plan and any dates to add, decisions pending that need outside counsel input, and budget against the authorization in `matter.md` along with any variance to flag.

**Why does one draft have three items and another five?** The decisions item is omitted and the list renumbered when no such decisions are open. A fifth item, a specific ask taken from the open questions in `matter.md`, appears only when material and relevant.

**Does the header on the draft go out with the email?** No. The work-product header covers only the internal markdown record. An email to outside counsel on a retained matter is privileged in its own right and should carry the house marking from `CLAUDE.md`, typically `Privileged & Confidential — Attorney-Client Communication / Attorney Work Product`.